**`tool_result`: where a low-trust file goes in a Claude request**

On Claude models with preserved thinking, such as Claude Opus 5.5 and Claude Sonnet 5.6, `tool_result` is the one block type to use for a file your user wouldn't expect Claude to trust. Preserved thinking determines which thinking blocks from earlier turns the model can use when your code sends them back. Files of this kind belong inside a `tool_result` block and in no other part of the request.